Asking a Claude Managed Agents (beta) stream to preview an event type other than `agent.message` or `agent.thinking` gets the request rejected. The fix is to remove the unsupported value from the opt-in list, as in this Python call, which requests `agent.message` alone:

```python
with client.beta.sessions.events.stream(
    session.id, event_deltas=["agent.message"]
) as stream:
    for event in stream:
        print(event.type)
```

The rejection is recognizable as a 400 error whose text names the parameter, `event_deltas`.